**Q: If I want the same Claude Code preferences in every repo I work on, I have to copy them into each project's CLAUDE.md, right?**

No. There is a single file for that purpose. The claude-md-improver skill, part of the CLAUDE.md Management plugin in Anthropic's claude-plugins-official repository, recommends putting user-wide preferences in `~/.claude/CLAUDE.md`. The skill calls these "global defaults" and describes that file as holding user-wide defaults across all projects. It differs from the two project-level files that the skill lists: `./CLAUDE.md` is the project context shared with a team through git, and `./.claude.local.md` holds gitignored personal settings.